The team behind a pet-grooming scheduler reaches Claude through Foundry, and a colleague who works on the first-party Claude API has sent over a list of money-saving ideas. Should all of them go into the ranked plan? Not until each is checked against Foundry. A cost lever, meaning any change that lowers spend, can work on the first-party Claude API and still be unavailable on Bedrock, Vertex, Foundry, Claude Platform on AWS, or Claude Models on Google Cloud (Anthropic managed). Availability also changes across releases, so it is looked up, never assumed.

The check comes before sizing. Any lever that cannot ship on Foundry is dropped before anyone estimates its savings, because ranking it serves no purpose. It stays in the report under "skipped", with the availability reason written beside it.